How often should a harness for Claude Fable 5 split work across helper agents? Frequently, because this model is more ready than earlier ones to send several helpers off at the same time. That readiness should come paired with clear direction, so the prompt needs to spell out the circumstances in which handing work off makes sense. The helpers in this pattern are known as parallel subagents.